`anthropic-beta` is the HTTP header that carries the beta opt-in for scheduled deployments in Claude Managed Agents, and its required value is `managed-agents-2026-04-01`. Raw HTTP callers send it themselves, for example in curl:

```bash
-H "anthropic-beta: managed-agents-2026-04-01"
```

SDK users can skip this step for methods under `client.beta.deployments.*` and `client.beta.deployment_runs.*`, which set the header automatically.